A warehouse app turns supplier packing slips into JSON records, with optional fields marked `nullable` in its schema. The parser assumes that every reply fits. The app was written for Claude Opus 4.5 and is being ported to Claude Opus 5.6.

Structured outputs and strict tools both hold the model's output to a schema. When migrating either to Claude Opus 5.6 from Claude Opus 5.5, 5, 4.8, 4.7, 4.6, 4.5, 4.1, Claude Sonnet 5.5, or Claude Sonnet 5, make two changes. Handle output that fails your schema, and remove nonstandard schema keywords such as `nullable` from output schemas and strict tools.

Code from Claude Opus 4.5 or 4.1, like this app, also replaces `output_format` with `output_config.format`. The Ruby SDK calls it `output_config.format_`, Java and PHP use `outputConfig.format`, and C# and Go use `OutputConfig.Format`.